A tutoring company sends the same long chemistry syllabus to Claude with every student question. Mateo, who maintains the service, wants to see how much of that input is being stored for reuse and how much is being served from what was already stored.

Three fields of the `BetaUsage` object in the Claude beta Messages API show this. `cache_creation_input_tokens` counts the input tokens used to create the cache entry. `cache_read_input_tokens` counts the input tokens read from the cache. Both are a number with a minimum of 0, or null. The third field, `cache_creation`, is a `BetaCacheCreation` object or null, and it breaks the cached tokens down by TTL (time to live).

Since either count can be null, Mateo guards against that when logging:

```python
written = usage["cache_creation_input_tokens"] or 0
read = usage["cache_read_input_tokens"] or 0
```